**What's the minimum for defining my own tool?**

*First time writing a custom tool for the Claude beta Messages API. What do I have to supply?*

A custom tool (`BetaTool`) requires `name` and `input_schema`. The `name` is 1 to 128 characters matching `^[a-zA-Z0-9_-]{1,128}$`, and it is how the model calls the tool in `tool_use` blocks. The `input_schema` is a JSON schema for the tool's input, with `type: "object"` and optional `properties` and `required`.

```json
{
  "name": "get_weather",
  "input_schema": {
    "type": "object",
    "properties": {"city": {"type": "string"}},
    "required": ["city"]
  }
}
```

You may set the tool's own `type` to `"custom"` or omit it. Optional fields include `input_examples` and `cache_control`.